**Questions about builder method names in the Claude Java SDK**

*I set my system prompt with `.system(text)`. Where does the cache marker go?*

It cannot go there, since the `.system(String)` overload carries no cache control. Switch to the list form, in which each `TextBlockParam` can hold a `CacheControlEphemeral`, the object that marks content for prompt caching:

```java
.systemOfTextBlockParams(List.of(
    TextBlockParam.builder()
        .text(longSystemPrompt)
        .cacheControl(CacheControlEphemeral.builder().build())
        .build()))
```

*Is a text block the only thing that accepts `.cacheControl(...)`?*

No. Two more builders have a method of that name taking a `CacheControlEphemeral`: `MessageCreateParams.Builder`, where it sits at the top level of the request, and `Tool.builder()`, which defines a tool.

*My PDF is already uploaded through the Files API. Which method points a document block at it?*

`DocumentBlockParam.builder()` has a shortcut that takes the file's id directly:

```java
DocumentBlockParam doc = DocumentBlockParam.builder().fileSource(id).build();
```

*I am calling `client.beta().messages()`. Should I write `addUserMessageOfBetaContentBlockParams`?*

That name is wrong. The beta builder, from `com.anthropic.models.beta.messages.MessageCreateParams`, calls the method `.addUserMessageOfContentBlockParams(...)`, exactly as the non-beta builder does. Only the element type differs: the beta method expects `BetaContentBlockParam` items. An image, for instance, is a `BetaImageBlockParam` wrapped by `BetaContentBlockParam.ofImage(...)`.

*Why do two classes share the name `MessageCreateParams`?*

One belongs to `com.anthropic.models.messages` and serves `client.messages()`. The other belongs to `com.anthropic.models.beta.messages` and serves `client.beta().messages()`. Import the one that matches the client path being called.